# Troubleshooting: Claude Desktop behaves differently after a December 2026 update

These entries are for administrators whose managed configuration stayed the same while Claude Desktop's behavior moved.

**Sign-in to a managed MCP server no longer receives its headers.** Release v18.35363.2 (2026-12-04, also covering 18.35363.0) limited where a `managedMcpServers` entry sends its `headers` and its `headersHelper` output: only to the scheme, host and port of its own `url`. A sign-in address somewhere else gets none of them. Serve that address at the matching scheme, host and port, or exempt it at your gateway, and do so before the remaining computers update.

**The built-in browser stopped asking at each step.** That same release changed `builtinBrowserEnabled`. In a Cowork task with a person attending, Claude dropped the per-step prompts on a private site that the person had put in Allowed sites. You can keep the prompts with `mcpPersistentAlwaysAllowEnabled` set to `false`, at the cost of ending saved approvals in Chat and Cowork.

**Tool search is on, though nobody enabled it.** Release v18.57950.1 (2026-12-08) switched tool search on for most gateways where `toolSearchEnabled` has no value. An explicit `false` keeps it off.

**Users see a prompt to import earlier sessions.** Look at `claudeAiImport.bannerBehavior`. Since v18.57950.1, leaving it unset with import turned on has meant that Claude shows the import prompt once it finds earlier sessions on the device. The value `off` suppresses the prompt.

**The blocked-domain list takes effect under a blocking default.** Release v19.9903.0 (2026-12-10) made `builtinBrowserBlockedDomains` apply also when `builtinBrowserDefaultDomainPolicy` is `block`. Review the list if your default policy is `block`.